**Q: I found a hiring report for "TechStart Inc" in the Claude cookbooks repo. Is that a real company's numbers?**

No. The file `claude_agent_sdk/chief_of_staff_agent/output_reports/hiring_decision.md` in the anthropics/claude-cookbooks GitHub repository is a sample output report for the chief of staff agent example built on the Claude Agent SDK. TechStart Inc is a made-up company, and the figures in the report, such as $10M in cash and 15% month-over-month revenue growth, are sample data. The report is titled "Budget Impact Analysis: Hiring 3 Senior Engineers", is dated December 4, 2024, and analyzes whether the fictional company should make those hires. Read it as an illustration of the agent example's output, not as financial information about an actual business.